**Inside an `agent.message` event**

An `agent.message` event on a Claude Managed Agents stream holds the agent's output in `event.content`, a sequence of blocks. Every block has a `type`, and blocks whose type is `"text"` expose their string as `block.text`. In the Anthropic Python SDK, a handler checks the event type, loops over the blocks and filters on the block type before reading the text.

```python
with client.beta.sessions.events.stream(session_id=session.id) as stream:
    for event in stream:
        if event.type == "agent.message":
            for block in event.content:
                if block.type == "text":
                    print(block.text, end="", flush=True)
```